For months, Ibrahim's Python automation ran on a Windows machine using the npm-installed `claude.cmd`. He upgraded his dependencies on Monday, changed no code, and now gets a `CLIConnectionError` saying `Refusing to execute batch script`. He suspects a regression and considers pinning the old release.

The change comes from a version boundary in the Python Claude Agent SDK. Before `claude-agent-sdk` 0.2.124, the SDK spawned batch scripts through `cmd.exe` without checking for `.bat` or `.cmd` files. Newer versions refuse them deliberately, because `cmd.exe` re-parses the command line and an argument value can execute injected commands. Pinning an older release would mean running without that protection.

The fix is a native `claude.exe` for the Claude Code CLI. Ibrahim can install one with `irm https://claude.ai/install.ps1 | iex` in PowerShell, then repoint or remove any `cli_path` in `ClaudeAgentOptions`.